# Reusing the hosted Managed Agents examples on a self-hosted server

A self-hosted Claude Managed Agents server, which organizations request through their Anthropic account team, has the same API as Anthropic's hosted Managed Agents service. The hosted guides' feature examples therefore apply to it, with some adjustments.

The first adjustment concerns the address. The official SDK and the `ant` CLI read `ANTHROPIC_BASE_URL` and `ANTHROPIC_API_KEY`, so their examples call your server when you run them in a terminal where both are set. The cURL examples name `https://api.anthropic.com` directly, and you replace that address with `$ANTHROPIC_BASE_URL` before running one.

The second concerns the inference provider that the server uses. Some fields of an agent definition depend on it, and so does the set of web tools that exist. Agents can search or fetch only after web tools are turned on.

The third concerns event streams. The first example in the hosted Session event stream guide closes the stream at any pause. On a self-hosted server, start from a loop that keeps reading when the session has only paused for a tool call, which the stop reason `requires_action` signals. In the Python SDK, where `stream` is the session's open event stream:

```python
for event in stream:
    match event.type:
        case "session.status_idle":
            if event.stop_reason.type != "requires_action":
                break
        case "session.status_terminated":
            break
```

This matters even for agents without custom tools. If no worker (the process that runs built-in tools such as `bash`) takes a call for about 3 minutes, the session pauses until a worker returns the result, and the turn resumes afterward.

Data has two routes into a session and out of it: the sandbox's working directory and the Files API.